**I've been prompting Claude for a long time, one task per message. Should I write requests differently for Claude Duet?**

Consider handing it the whole responsibility where you would once have given a single task. Claude Duet (research preview) is proactive: it doesn't have to wait to be asked, and it can keep an eye on your work while you're away, which makes longer-running and more ambitious asks possible.

A single-task request reads, "Draft replies to the emails that are waiting on me." The ongoing version is, "Don't let anyone wait more than two days for a reply from me. Draft the replies and bring them to me to send." Invoices work the same way: "Keep my invoices paid on time. Chase down anything overdue, and bring me the reminders to approve."